**Can a Claude Code hook launch my dev server and leave it up? Mine works, but the hook lingers for several seconds afterward.**

Yes, a hook can start a long-running program and leave it running while the session continues. In the hook's script or shell-form command, do two things: run the program in the background, and redirect both its stdout and its stderr. In Bash:

```bash
npm run dev > dev-server.log 2>&1 &
```

This sends both streams to `dev-server.log`. The lag you see is probably a missing redirect. If the program's stdout and stderr aren't redirected, a hook that isn't async takes up to 10 seconds to finish after its own process exits.